Viewing Zoom scheduler data covers listing and getting schedules, scheduled events and availability. It also includes fetching a scheduled event attendee, a user or a routing response, listing the team, and calling Report analytics. The Zoom plugin's classic OAuth scopes reference attaches this same set of eleven APIs to two scopes, both labeled "View scheduler": `scheduler:read` and its admin variant `scheduler:read:admin`.